# Comparison: who removes the old messages in threshold and on-demand compaction

Claude Platform has two kinds of compaction, and history code written for one is wrong for the other. Each produces a `compaction` block, a content block holding a summary of earlier messages, but they place it in opposite ways.

| | Threshold compaction | On-demand compaction |
|---|---|---|
| Where the block sits | After the messages it summarizes | First in `messages` |
| Who drops the summarized messages | The API | The application |

On-demand compaction is a beta (header `compact-2026-09-04`) in which the application requests the summary by sending `"compaction": {"type": "summarize"}`. Its block may be an `assistant` message of its own, or the first content block of the first message, whether that message has the `user` or the `assistant` role.

A habit carried over from threshold compaction is to append the block and leave the old messages where they are. With an on-demand block, any summarized message still in front of it makes the request fail with a 400 error, `compaction_block_misplaced`.

Moving the block to the front while keeping those messages behind it can pass without an error, but the API then sends them to Claude a second time. Omitting the block from a later request can pass just as quietly and leaves Claude with no summary. On models with preserved thinking, both slips also invalidate thinking. Leftover summarized messages invalidate the thinking in them and after them. A missing block invalidates thinking since the swap, plus earlier thinking unless the full history is resent.

The summarizing request has restrictions of its own. It can't carry `context_management`, which doesn't combine with on-demand compaction on one request. It also has to omit `stop_sequences`, `output_config.format`, and a `tool_choice` of type `any` or `tool`, because the API rejects these controls, which would do nothing on a summarization call.